**Q: `CronCreate` is a real Claude Code tool, so why does the zero-tools error say it's not available to subagents? I'd really like my agent to have it.**

Subagents in Claude Code run in the background by default, and background subagents keep a smaller set of built-in tools that drops some, including `CronCreate`. An entry that only a foreground subagent can use is therefore reported as not available.

If the agent can do without the tool, remove the entry from its `tools` list. To keep it, let Claude wait for the subagent: one that Claude waits for runs in the foreground and retains the tool. Check the definition first, and delete `background: true` if it's there, since that field holds the subagent in the background.